A finance director wants to know which hourly figures end up in a price when nobody is asked for them. The quote-build skill in the Claude for Manufacturing plugin resolves labor, burden and margin rates in a fixed order, never asking in the run and never inventing one:

1. The variables `MFG_LABOR_RATE`, `MFG_BURDEN_RATE` and `MFG_MARGIN_RULES`, checked by name and never printed. These win. A stored value for the same rate is never printed anywhere, only named as also held.
2. A confirmed rate in the `## Plant rates` file at `rates_path`, or `### Commercial rates` in an older profile. Claude prices on it with no label.
3. A placeholder in the same place. Claude prices on it and labels it.
4. Nothing found. The lines that the rate feeds are blocked by name, and the rest of the quote is still produced.